Priya co-founded a four-person logistics company that runs on AWS, and she has been stuck for a week on an architecture question that none of her engineers has faced before. She uses Claude daily and wonders whether it can draw on AWS guidance written for small companies like hers.

The Claude marketplace lists a plugin called AWS Startups Solution Architecture. It comes from the AWS Startups Solution Architecture team, and its listing describes it as offering "Technical AWS solutions for the problems startups get stuck on." The listing page has an "Add to Claude" link, which is how Priya would install it. The plugin bundles six skills, among them multi-tenant-isolation and cost-regression-check, so she can check whether one of them matches the problem holding up her team.